The self-hosted sandbox option of Claude Managed Agents covers tool execution and the sandbox filesystem, both of which stay on infrastructure you control. It does not cover memory stores attached to a session. Anthropic continues to store their contents, and those contents are copied into your sandbox for the session.